**Same harness, two Vertex projects. The one we opened in September 2026 returns 400s on replayed thinking blocks and the old one doesn't. Why the difference?**

The date of first use explains it. On Bedrock and Vertex, when `prefix_mismatch_behavior` is unset, the preserved-thinking 400 applies to accounts and projects that first used Claude there on or after August 31, 2026. That 400 is the refusal of a `thinking` block whose preceding conversation was edited. Earlier accounts and projects might or might not get it, so your older project isn't exempt and could begin failing.

This rule covers models other than Claude Opus 5.6, Claude Sonnet 5.6, Claude Fable 5.2, Claude Mythos 5.2 and Claude Mythos 5.1. In both projects, fix the history edits or set the field explicitly.